The `basic` auth type of a Claude Tag Bundle credential, a secret a Bundle holds for an outside service, sends a username and password by HTTP Basic authentication. The `username` is 1 to 512 bytes. The `password` is up to 8,192 bytes and can be empty. Neither value is ever returned. In the Claude API's beta Create Bundle Credential request it looks like this:

```json
"auth": {
  "type": "basic",
  "username": "svc-user",
  "password": "example-password"
}
```